Two weeks before a hearing, an in-house counsel at a Korean shipping company has the court file, a stack of exhibits and both sides' written arguments for one dispute. A general answer about Korean law will not help him much; he needs analysis grounded in those particular papers.

SuperLawyer, a Claude marketplace plugin built by Law&Company, addresses this through its MCP server. Besides answering questions on Korean statutes and case law, the server supports analysis over documents held in the user's case knowledge bases, which are stores of documents kept for each case. The listing gives case records, documentary evidence and briefs as examples of such documents.

With his papers stored in the case's knowledge base and a SuperLawyer account, which is required, he can ask about them in a Claude conversation.